A finished triage in Anthropic's customer-support plugin puts the main decisions at the top: a one-line summary of the issue, the category, the priority with a brief justification, and the product area. Below them come five headed sections in this order:

```
### Issue Summary
### Key Details
### Routing Recommendation
### Suggested Initial Response
### Internal Notes
```

The Issue Summary runs 2–3 sentences. This layout is the output template that the ticket-triage skill prescribes.